`X-Claude-Code-Session-Id` is a header that Claude Code began adding to its API requests in version 2.1.86 (March 27, 2026). It was added so that a proxy can aggregate requests by session without parsing the request body. A separate header, `x-client-request-id`, had arrived in Claude Code 2.1.84 (March 26, 2026). That earlier header was added to API requests for a different job, debugging timeouts.